Zoom webhooks, the event notifications sent to an integration, have their own entry in the forum-questions checklist of the Zoom plugin's rest-api skill, in Anthropic's knowledge-work-plugins repository. The skill lists three common asks. The first concerns verification, either CRC or event verification. The second is quoted as "which event proves the user actually joined?" The third is about limiting events to subsets of users.